`auto_raise.reverts_to` tells what happens when an automatic raise of a per-user spend limit is reverted, in rows from the Claude API's beta List Effective Spend Limits endpoint (Claude Enterprise organizations only). If the member had a per-user limit before the raise, the revert restores that earlier amount. If the member had none for the period, the object has type `inherited`: the revert removes the limit, and any inherited limit applies again. The first variant looks like this:

```json
"reverts_to": {
  "amount": "50000",
  "type": "amount"
}
```